Three Claude Code versions trace the automatic retry at the limit named in a `max_tokens` error: it came with 2.1.326, was removed in 2.1.329, and returned when 2.1.330 reverted that removal. For 2.1.329, the changelog told users behind a gateway whose model accepts fewer output tokens to set that limit themselves through `CLAUDE_CODE_MAX_OUTPUT_TOKENS`.